**Sealed Safety Data after Anthropic's access is gone**

Sealed Safety Data in a customer-owned Amazon S3 bucket stays there after you remove Anthropic's access, and it remains until you delete it yourself. Transcripts and Safety Cases follow a different path: those already in the bucket last until the bucket's lifecycle rules expire them. Both rules apply when you stop using a bucket with Enterprise Frontier Safeguards (EFS), which is in beta.